# Worked example: turning private OAuth metadata into connector values

A Claude Enterprise team reaches its MCP server through an MCP tunnel. Its authorization server (the identity provider) is private and has a tunnel route named `login`, which gives the tunnel hostname `https://login.abc123.tunnel.anthropic.com`. The team chose **Tunnel OAuth configuration**, a connector setting that holds the OAuth URLs so that the metadata stays unedited. The authorization server publishes this:

```json
{
  "issuer": "https://sso.example.corp:8443",
  "authorization_endpoint": "https://sso.example.corp/authorize",
  "token_endpoint": "https://sso.example.corp:8443/oauth/token",
  "registration_endpoint": "https://sso.example.corp:8443/oauth/register"
}
```

**Issuer** is copied as published: `https://sso.example.corp:8443`. It has to be the `https://` identifier in the server's metadata and tokens. An internal name is acceptable, since Claude validates against the value and opens no connection to it.

**Authorization endpoint** stays `https://sso.example.corp/authorize`. Members' browsers load this URL, so it needs the host and port they use, either public or on the corporate network. A hostname under `tunnel.anthropic.com` isn't allowed here.

**Token endpoint** becomes `https://login.abc123.tunnel.anthropic.com/oauth/token`. Only the host and port are replaced, and the path `/oauth/token` carries over unchanged.

**Registration endpoint (optional)** becomes `https://login.abc123.tunnel.anthropic.com/oauth/register`, because this team uses dynamic client registration, which requires the field. A team with its own OAuth client must leave it blank.

The published token URL can't be pasted in directly. The token and registration fields take `https://` URLs under `tunnel.anthropic.com`, or a public URL that Claude can reach with the same scheme, host and port as **Authorization endpoint**. The published URL is private and uses port 8443, so it fails on both counts. The limit exists because Claude sends the token exchange and the client credentials to these two URLs.